**Some binaries my agent runs skip the proxy env vars entirely. If I force them through with iptables, can I drop the CA certificate setup?**

No, you still need it. In a Claude Code or Agent SDK deployment, there are two ways to catch tools that ignore `HTTP_PROXY`/`HTTPS_PROXY`. You can use proxychains to intercept their network calls, or configure iptables to redirect outbound traffic to a transparent proxy, which intercepts at the network level with no client configuration.

Either technique does one job: making sure the traffic arrives at the proxy. To read or modify HTTPS requests, such as injecting credentials, both still depend on a TLS-terminating proxy and on its CA certificate being trusted in the agent's trust store.